Kwame produces a weekly interview podcast recorded over Zoom. Each week he checks repeatedly until the cloud recording is ready and then downloads it by hand. He would like his server to react once the file becomes available.

The Zoom plugin in Anthropic's knowledge-work-plugins repository describes the fitting pattern in its webhooks subscriptions reference: the Webhooks → REST API skill chain. Skill chains combine webhooks, which are real-time event notifications that Zoom sends to an endpoint, with REST API calls. Here the order is to receive an event and then fetch details, and the listed use case is recording download on completion. The matching event is `recording.completed`, which fires when a recording is processed and available. Kwame subscribes his HTTPS endpoint to that event, and when it arrives, his code turns to the Zoom REST API for the details and downloads the episode.